**This morning's traffic isn't in the report yet**

A batch of Claude requests sent at 9:00 would typically have shown up by about 9:30 in the legacy Usage and Cost API's usage data, while its cost data is daily. After a migration, the same traffic typically appears by 13:00 and may take until 9:00 the next day. That 4-hour typical delay and 24-hour upper figure belong to the Usage and Cost Analytics API (beta), whose values can be revised later, with no fixed date after which a month is final.